`memory_store_id` is a keyword argument on some Claude API Python SDK calls for Managed Agents memory stores (public beta). `memories.retrieve` and `memories.update` use it, with the memory's own ID in the first position. `memories.list` and `memories.create` instead receive the store's ID as the first positional argument.

```python
memories = client.beta.memory_stores.memories
memories.list(store.id, path_prefix="/")
memories.create(store.id, path="/notes/a.md", content="Dates are ISO-8601.")
memories.retrieve(memory_id, memory_store_id=store.id)
memories.update(mem.id, memory_store_id=store.id, content="All reports use GAAP formatting.")
```